**How long can a plugin skill's SKILL.md get, and what else should I check about its content?**

According to the skill-development skill in Anthropic's plugin-dev toolkit for Claude Code, the body should be focused and lean. Its validation checklist gives 1,500-2,000 words as ideal and under 5,000 as the maximum. Its best-practices summary sets a tighter warning as well: don't put everything in SKILL.md, which it describes as more than 3,000 words without a references/ folder.

The remaining content checks say that the body uses imperative/infinitive form (verb-first instructions), that detailed content has been moved to references/, that examples are complete and working, and that scripts are executable and documented.